**Which containers stop, and which stay up, right before the backup? Docker Compose, self-hosted Claude Managed Agents, egress gateway enabled.**

Stop the sandboxes and, since you use the egress gateway, `cma-egress`. Run this in the old Compose directory:

```bash
docker compose stop sandbox cma-egress
```

A deployment without the gateway runs `docker compose stop sandbox` alone. Everything else stays running, because the backup that follows needs the stack's database.

Run the command only after sessions have finished and idle sandboxes have had time to save their memory store files. That wait is 1 minute longer than `CMA_SANDBOX_MAX_IDLE` in the old `.env`, or 2 minutes by default.